To track which department owns each Claude Platform Workspace, Jerome Wang has been cramming cost center codes into the names, producing labels nobody can read. Tags do this job more cleanly. The Claude API's beta Create Workspace endpoint, `POST /v1/organizations/workspaces`, accepts `tags` as user-defined string key-value pairs, and the returned `BetaWorkspace` object includes them in its own `tags` field:

```json
{
  "name": "Support Bot",
  "tags": {
    "department": "support",
    "cost_center": "4410"
  }
}
```

Both keys and values are strings, which is why the cost center is quoted. One naming rule applies: a tag key may not begin with `anthropic`. A key such as `anthropic_project` is therefore off limits, and Jerome would use something like `project` in its place.